**How can my script tell why a Claude Tag bundle request failed?**

*I'm automating bundle setup from our approval workflow. When a call fails, is there something machine-readable I can branch on, or do I have to parse messages?*

Look at `error.details.error_code` in the error response. The Claude Tag API, in beta for organizations on a Claude Enterprise plan, puts a code there for some failures on the bundle endpoints under `https://api.anthropic.com/v1/organizations/claude_tag`. The code names the cause: `api_key_scope_missing` points to a key without the needed scope, and `bundle_limit_exceeded` means your organization has 400 or more bundles.

Only some errors include a code, so write your handler to cope when the field is absent. A `404` with no code is one such case, and it calls for checking your IDs and the `anthropic-beta` header.